**Spotting a retried MCP event delivery**

Two POSTs that are attempts at the same message differ in timestamp and signature, since an MCP server regenerates both for every attempt. What stays constant is the message identifier, so that is the value an endpoint SHOULD deduplicate on. It arrives in the `webhook-id` header, which labels the message and not the event behind it. The MCP Events Extension (SEP-3415, 2026-10-05) also makes signature verification mandatory ahead of processing, and recommends turning away anything with a `webhook-timestamp` older than 5 minutes.